Add Federation Rule Workspace is the Claude API beta endpoint for enabling a workload identity federation rule in a workspace, and the rules it can manage depend on each rule's `oauth_scope`. With an OAuth token, a caller can manage rules whose `oauth_scope` is `workspace:developer` or `workspace:inference`. For rules with any other scope, a Console session may be needed. The caller's own token must carry the `org:admin` scope.